One template with two variables can render both Claude buttons, because the class `claude-button` and the inline logo are identical across Anthropic's samples. Starting from this markup (SVG shortened):

```html
<a class="claude-button" href="/auth/claude">
  <svg ...>...</svg>
  Sign in with Claude
</a>
```

swap in `/claude/billing/link` as the link target and "Link your Claude organization" as the text. What was the Claude sign-in button is now the Linked billing button. Both belong to Claude Platform OAuth, which is still in beta and may change.